Adding a skill to a Claude Code plugin takes two shell commands rather than the `init_skill.py` script that the generic skill-creator uses. The skill lives directly under the plugin's `skills/` directory in a simpler, manually made structure. One command makes the `references`, `examples` and `scripts` folders, and the other creates an empty SKILL.md:

```bash
mkdir -p plugin-name/skills/skill-name/{references,examples,scripts}
touch plugin-name/skills/skill-name/SKILL.md
```

The plugin-dev plugin's skill-development skill gives these commands as Step 3 of its Skill Creation Process.